A department head at a university tells Tomasz, the systems administrator, that she wants to know who on her staff belongs to their Claude organization right now. Several people joined and left over the semester, so an old spreadsheet is no use to her.

Tomasz can get the answer from the Claude Compliance API, whose Organizations group includes an endpoint that lists the current user members of an organization:

```
GET /v1/compliance/organizations/{org_uuid}/users
```

He replaces `{org_uuid}`, the path parameter that identifies the organization, with the identifier of the department's organization and sends the GET request. Because the endpoint reports current members, its result matches the department head's question about who belongs today, which the outdated spreadsheet cannot do.